**Fee handling in two Claude commerce demos**

Fees get specific treatment in two of the four fictional verticals in Anthropic's commerce-agents repository. All-in fee disclosures and fee-preserving price moves appear beside timed holds, waitlists, transfers, a venue map, event pacing and hold releases that add real capacity in ACME Tickets, found at `examples/entertainment/`. Server-authored fee disclosures and protected regulated fees appear beside account context, a plan matrix, plan mix and price moves naming the lines affected in ACME Mobile, found at `examples/telecom/`.